Two different ceilings can halt Claude Platform's web fetch tool. Going over a rate limit yields `too_many_requests`, and going over the maximum count of web fetch uses yields `max_uses_exceeded`. Two other failures involve no ceiling at all. When retrieving the page ends in an HTTP error, the result carries `url_not_accessible`. When the fault is an internal error, the code in the `web_fetch_tool_result` block is `unavailable`.